The triage file produced by the `/demand-received` skill, from the litigation-legal plugin in Anthropic's claude-for-legal repository, is written to this path, where `[slug]` identifies the inbound demand:

```
~/.claude/plugins/config/claude-for-legal/litigation-legal/inbound/[slug]/triage.md
```

Its template starts with a work-product header set by the plugin config. After that, it covers the demand, facts alleged, legal basis cited, threats, the portfolio cross-check, the merit assessment, response options, deadlines and immediate actions.